**Decision guide: choosing an analysis in the Chronograph LP plugin**

The Chronograph LP plugin in the Claude marketplace serves LP teams, where LP means limited partner, the investor in private capital funds. These questions point to the part of the plugin that fits a given analytical need, following the descriptions in its listing.

**Is the question about the cashflows of a portfolio that already exists?** Choose `chronograph-cashflow-forecast`. It draws on Chronograph MCP data and a Takahashi-Alexander style model to produce LP-level private capital cashflow forecasts.

**Is the question about future commitments to funds?** Choose `chronograph-commitment-pacing-planner`. With Chronograph portfolio data and a cashflow-projection model, it plans forward commitments so that a target private capital allocation is reached and then held.

**Is the question about underlying exposure across several funds?** Choose `chronograph-look-through-exposure-scan`. Look-through exposure is the underlying exposure that an LP has through its funds. The scan aggregates it across funds along six dimensions: company, sector, geography, vintage, strategy and currency. It relies on the Chronograph top-exposures tool and surfaces concentration.

**Does the work cross several of these areas?** Choose `chronograph-lp-analyst`, which the listing calls an "End-to-end LP portfolio analysis orchestrator." Its scope takes in cashflow forecasting, commitment pacing and look-through exposure scans, along with prep for meetings with the GP, the fund manager. All of this work runs from permissioned Chronograph data.